**Half our admins saw a Google consent screen when opening the Claude Console and the others never did. The ones who didn't use Workforce Identity Federation. Is something broken, and will our SDK calls hit that prompt too?**

Nothing is broken. In Claude Models on Google Cloud (Anthropic managed), people who sign in with Workforce Identity Federation don't get the consent screen, which is the page where Google asks you to allow the Claude Console. Your code isn't affected either. The consent screen applies only to the Claude Console, so API and SDK calls from your own code to Claude Models on Google Cloud (Anthropic managed) aren't subject to it.